# Maintenance checklist for an Agent Skill that keeps growing

Run through these checks whenever you extend an Agent Skill, the `SKILL.md` instructions and supporting files that Claude uses for a task.

**1. Does any instruction depend on today's date?** Search for sentences like "If you're doing this before August 2025, use the old API. After August 2025, use the new API." Such text will become outdated and does not belong in a Skill.

**2. Is deprecated material kept apart?** The approach in use goes under a "Current method" heading. Legacy material goes under "Old patterns", for instance inside a `<details>` block whose summary reads "Legacy v1 API (deprecated 2025-08)". The history stays available without crowding the main instructions.

**3. Do different task types get an explicit decision point?** The conditional workflow pattern has Claude determine the task type first and then follow the matching branch:

```markdown
1. Determine the modification type:

   **Creating new content?** → Follow "Creation workflow" below
   **Editing existing content?** → Follow "Editing workflow" below

2. Creation workflow:
   - Use docx-js library
   - Build document from scratch
   - Export to .docx format

3. Editing workflow:
   - Unpack existing document
   - Modify XML directly
   - Validate after each change
   - Repack when complete
```

**4. Have the workflows outgrown the main file?** If they have become large or complicated, with many steps, consider pushing each into its own file and telling Claude to read the one that matches the current task. For the Skill above, the routing step could become (file names are illustrative):

```markdown
**Creating new content?** → Read [CREATING.md](CREATING.md)
**Editing existing content?** → Read [EDITING.md](EDITING.md)
```